# Briefing for reviewing attorneys: limits of a reg-gap-analysis draft

**Subject.** The reg-gap-analysis skill in the ai-governance-legal plugin of Anthropic's claude-for-legal repository drafts a gap list and remediation plan for an AI regulation. The skill states several limits that a reviewer should know.

**Citations are unverified.** They were generated by an AI model and have not been checked against primary sources. The skill asks for a verification pass in a legal research tool (Westlaw, CourtListener or the firm's platform) before anyone relies on a statute, regulation, delegated act, guidance or case. The pass should cover accuracy, currency and subsequent history. The skill notes that fabricated or misquoted citations in filed materials have resulted in sanctions.

**Tags set the order of checking.** Each citation carries a source tag that shows where it came from, such as `[EUR-Lex]` or `[web search — verify]`. According to the skill, citations with a `verify` tag carry higher fabrication risk and should be checked first.

**Ambiguous text is not settled here.** The skill does not interpret ambiguous regulatory language authoritatively, and it singles out the EU AI Act as having significant interpretive questions that are not yet resolved. Where a regulation is genuinely ambiguous, Claude is told to say so, state the conservative read, and flag the point for outside counsel if the issue is material.

**The plan is only a plan.** The skill plans fixes and does not implement them.

**Specialists are still needed.** Where specialized knowledge is required, as with healthcare AI or financial services model risk management, the skill does not substitute for sector-specific legal counsel.